Claude Desktop supports enterprise deployment on Windows and macOS via MDM (mobile device management). Administrators rolling it out across an organization also have managed configuration and extension allowlists to work with. An extension allowlist is a list of the extensions that are permitted. Together, these capabilities make Claude Desktop something an IT team can distribute and configure during a Claude Enterprise deployment.